**How to word a system prompt when Claude batches too little or too much**

System prompt text can move Claude's parallel tool use (several `tool_use` blocks in one response) in either direction. These steps assume the Messages API and a Claude 4 or later model such as `claude-opus-5-6`.

1. **Rule out other causes.** Weak prompting is one of four things to check when expected parallel calls don't appear. The others are tool result formatting in the conversation history, which is the most common issue, the measured average of tool calls per message, and dependencies among the calls in a batch.

2. **Too little batching: add the stronger prompt.** Use it when default prompting isn't sufficient:

```text
<use_parallel_tool_calls>
For maximum efficiency, whenever you perform multiple independent operations, invoke all relevant tools simultaneously rather than sequentially. Prioritize calling tools in parallel whenever possible. For example, when reading 3 files, run 3 tool calls in parallel to read all 3 files into context at the same time. When running multiple read-only commands like `ls` or `list_dir`, always run all of the commands in parallel. Err on the side of maximizing parallel tool calls rather than running too many tools sequentially.
</use_parallel_tool_calls>
```

3. **Dependent calls grouped together: add a limit.** This line lowers how often calls that rely on each other share a batch:

```text
Only batch tool calls that are independent of each other.
```

4. **Handle the cases that remain.** The line reduces dependent batches, so some can still occur. When your code runs a batch concurrently and a call fails because its prerequisite was unfinished, send its `tool_result` with `is_error: true` and the natural error message. Claude reissues that call on the following turn.